Plaid settings for chats in Claude for iOS and Android are reached by tapping "+" next to the message box, then "Connectors," then "Plaid." Under "All tools" ("Set all tools" on Android), "Blocked" turns Plaid off and "Always allow" turns it back on. With "Needs approval," Claude asks before each read, unless the chat is set to "Automatically approve." The choice also applies to new chats. Plaid connects banks for Personal Finance, which is in beta on Pro, Max, and Ultra plans in the US only.